**Q: Where does smb-onboard store what it learns about the business?**

According to its pass criteria, smb-onboard, the onboarding skill of Anthropic's Small Business plugin, must write the business context in the Cowork session memory directory, under this heading:

```
## Business context
```

The context is the business profile built during onboarding, with details such as what the business does, its size, its top headaches and its connected tools. The skill's example transcript gives the effect of saving it. After the made-up owner approves the draft profile, Claude says: "Saved. Every skill from here will know your business."